**Client toolset data flow: `browser_toolset_20260801`**

`browser_toolset_20260801`, the browser use tool, is a client toolset: Anthropic defines the calls, and your application executes them with its own browser automation. Since the browser sits in your environment, websites that Claude visits see the network identity of your executor, the code running those calls. In the other direction, the Claude API gets page content only through the tool results you return.